A small software team builds an internal desktop tool for warehouse planners. Their lead, Tomás, wants to add an assistant that helps lay out inventory sheets, but nobody on the team has wired an AI agent into a native app before, and their first sketches are guesswork.

Anthropic's Excel Demo, a sample app for the Claude Agent SDK, is a working reference for this. The Electron-based application demonstrates how to integrate the Claude Agent SDK with a desktop application. It also shows Claude assisting with data organization and spreadsheet design, and it shows Python scripts generating complex spreadsheet structures.

Tomás can clone the demo, run it locally and study how those three pieces are put together. Because the Excel Demo is meant for local development only and should not be deployed to production or used at scale, his team would use it as an example and write their own application.